Living World Kit Lite for RPG Maker is a plugin made by oasis-b and listed in the Claude marketplace on claude.com. Its listing says that, with the plugin added, Claude finds the bugs in an RPG Maker MV or MZ project and shows how to fix them. The listing also describes the plugin as "Free and read only."